**Slug, number or hex ID: identifying things in Sentry paths**

Filling in a Sentry REST API path means using the right kind of identifier for each object. Organizations and projects go in by slug, which is a string (`acme` for an organization, `backend` for a project). An issue goes in by numeric ID, and an event by an ID of 32 hex characters. A trailing slash is required on a few endpoints and accepted on most. The `sentry-api` skill in Anthropic's claude-tag-plugins repository labels these four values as follows:

```
{org}  {project}  {issue_id}  {event_id}
```